A list of every spot where your code edits the `system` prompt, `tools`, or earlier messages is the starting point for keeping Claude API `thinking` blocks valid. Claude Code builds that list from your own conversations. It captures a few multi-turn sessions and compares each request with the one that follows. The work happens in Find, the second of five steps in the `claude-api` skill's `/claude-api preserved-thinking-migration` subcommand.